**What is the Ralph Loop plugin, and what does Ralph Wiggum have to do with Claude?**

Ralph Loop is a plugin in the Claude plugin marketplace, and "Ralph Wiggum technique" is the name of the method it implements. The technique runs Claude in a while-true loop, meaning a loop that repeats unconditionally until something stops it. Each pass gives Claude the same prompt, and the repetition goes on until the task is complete. The marketplace listing describes the result as "continuous self-referential AI loops for interactive iterative development." In practice, Claude works on one task repeatedly, returning to it pass after pass, and does not treat its first attempt as final.